Use Inference hooks, not the Compliance API, to stop a request before it reaches the model in a Claude Enterprise organization. A hook sends the governed request's transcript to your AI security server, and when that server answers `deny`, the model never receives the request. The Compliance API can't provide this, because it acts only after the fact. Hooks aren't available on Amazon Bedrock or Google Cloud, and Claude Platform organizations (API access through the Platform) are out of scope.